**Q: I set up QuickBooks recently and skipped some of the setup screens. How is Claude supposed to keep that from breaking my content plan?**

The content-strategy skill in Anthropic's Small Business plugin tells Claude to run pre-flight validation, a check made before it requests profit and loss data. Without a business profile, the QuickBooks connector returns a `profile_info_required` error, a dead end for the user. The order of steps is:

1. Call `company-info` first.
2. If the industry is "Unknown," ask the user: "I need your industry to pull the right benchmarks. What industry are you in?"
3. Save the answer with `quickbooks-profile-info-update`.
4. Only then call `profit_loss_quickbooks_account`.

In the skill's example, the last call succeeds once the profile has been updated.